**Q: I read that Claude handles a million tokens of context now. Our app runs on Claude Haiku 4.5 and Claude Opus 4.5, so can we start sending 500K-token prompts?**

Not on those two models. Claude Haiku 4.5 and Claude Opus 4.5 each have a 200K-token context window, so a 500K-token prompt won't fit. Their max output is also lower, at 64K tokens. The 1M-token window and 128K max output belong to newer models such as Claude Haiku 5.5 and Claude Opus 5.6.

For a cost comparison, Claude Opus 4.5 is $5 per million input tokens and $25 per million output tokens, while Claude Haiku 4.5 is $1 and $5. Claude Opus 5.6 costs $4 and $20, and Claude Haiku 5.5 starts from $0.10 and $0.50.